**Finding files with a different license in terraform-provider-anthropic**

To learn which files in the anthropics/terraform-provider-anthropic repository fall under a different license from the rest of the project, read the NOTICE file, which lists them. Each of those files names its own license in its header. Everything else in the Anthropic Terraform provider is covered by the project's main license, which is the Apache License, Version 2.0, found in the LICENSE file.